**Q: Minimal Python example for calling Claude in Microsoft Foundry with an API key, please.**

Use the `AnthropicFoundry` client class from the `anthropic` package, installed with `pip install -U "anthropic"`:

```python
import os
from anthropic import AnthropicFoundry

client = AnthropicFoundry(
    api_key=os.environ.get("ANTHROPIC_FOUNDRY_API_KEY"),
    resource="example-resource",  # your resource name
)

message = client.messages.create(
    model="claude-opus-5-6",
    max_tokens=1024,
    messages=[{"role": "user", "content": "Hello!"}],
)
print(message.content)
```

Swap `example-resource` for the name of your Foundry resource, and put your key in the `ANTHROPIC_FOUNDRY_API_KEY` environment variable. The `model` value is your deployment name. Here it is `claude-opus-5-6` because deployment names default to the model ID, in this case Claude Opus 5.6. If you gave the deployment a custom name, pass that name instead.